**`tool_use` block fields (Claude Messages API)**

`tool_use` is a content block type in a Claude Messages API response that represents a tool call. It has an `id` string, a `name` string of at least one character, an `input` map, and a `caller`. The `caller` defaults to:

```json
{"type":"direct"}
```

The block also has an optional, nullable `toolset_name`. For a tool call made to a member of a toolset, it gives the toolset family. The value is 1 to 64 characters long and matches the pattern `^[a-zA-Z0-9_-]+$`.